`agent.message` is the buffered event through which Claude Managed Agents (beta) delivers an agent's response text on the session event stream. Buffered means that each one is emitted only after the model request that produced it completes, so none of its text is visible during generation. Event deltas are the opt-in addition that closes this gap: they send the text in increments, and a client can render those increments as a live preview while the model is still writing.